The Common Room plugin's contact-actions skill, published in Anthropic's knowledge-work-plugins repository, explains what happens to a seller's edits to RoomieAI messages, the outreach text that RoomieAI generates. An edit is saved on the contact and reused in later enrollments. Filter runs, which select an audience by segment, filter or signal instead of by name, can't carry edits. For any contact without a saved edit, RoomieAI writes the message at send time. The skill instructs Claude to tell the seller this.